Every night, a language school's grading tool sends thousands of practice essays to Claude Sonnet 5.5, each preceded by the same long marking rubric. Wen's cost sheet multiplies all tokens by the base price, and she suspects it overstates the bill.

Two features change her numbers, and the Claude Platform Pricing page (https://platform.claude.com/docs/en/about-claude/pricing) lists rates for both: batch discounts and prompt caching.

For Claude Sonnet 5.5, with MTok meaning a million tokens, base input is $2 / MTok and output is $10 / MTok. Batch API requests get a 50% discount on input and output. With prompt caching, a 5m cache write costs $2.50 / MTok, a 1h cache write $4 / MTok, and a cache read $0.10 / MTok. The rubric must reach 512 tokens to be cacheable on this model. Cache read prices differ by model, so Wen rechecks the page if she switches.